**Getting the next page of models from the Claude API**

One call to the beta List Models endpoint, `GET /v1/models`, returns 20 items by default, so the full list may span several pages. To advance, a client sends another request with the `after_id` query parameter, which takes the ID of the object that the new page should follow. The response already supplies that ID: it is the final ID in the `data` array, exposed at the top level as `last_id`. A client should allow for this field being null instead of a string.